**Try/except inside my tool function never fires on broken JSON. Where should it go?**

*Claude tool runner, streaming, eager input enabled.*

Move it outward. When eagerly streamed tool input can't be parsed at all, the Python and TypeScript tool runners (beta) surface the error from their iteration, so the thing to wrap is the loop over the runner.

Recovery differs from an ordinary validation failure. The error is raised before the `tool_use` block completes, the same as with a plain Python stream, so you have no `tool_use_id` to attach an error `tool_result` to. Re-issue the request instead. Limit the number of retries, and rethrow typed API errors such as `AuthenticationError` so they aren't handled as bad JSON.